**The subject starts with the right text but is still denied**

A JWT whose `sub` claim is `deploy-east` fails against a federation rule configured with `deploy`, even though the subject begins with that text. Claude Platform's Workload Identity Federation treats any value not ending in `*` as an exact match, and it distinguishes uppercase from lowercase. Writing `deploy*` makes the rule accept subjects that start with `deploy`. The rule setting in question is `subject_prefix`.